A task may draw on two custom Claude skills at once, for example one that holds brand guidelines and another that covers a reporting workflow. The author cannot link them by having one skill explicitly point to the other, since skills don't support references to other skills. Claude can instead bring several skills into use together on its own. This automatic combination of skills is called composability.